A QA lead runs nightly regression checks against a support agent that colleagues keep editing. She needs the checks to use the version she signed off on, while the demo environment should always pick up the newest one.

The `agent` parameter of the beta Create Session endpoint for Claude Managed Agents on Amazon Bedrock (`POST /anthropic/v1/sessions`) covers both cases. Sending the agent ID as a plain string pins the latest version for that session, which suits the demo:

```json
{"agent": "<agent ID>", "environment_id": "<sandbox ARN>"}
```

For the nightly checks, she sends an agent object that specifies both `id` and `version`, so the session uses exactly that version. A third form exists as well: an object with `type: "agent_with_overrides"`, which references an agent and replaces parts of its configuration for one session without altering the agent.